One response type for every operation is how the Claude Skills API works under the `skills-2025-10-02` beta header: creating a Skill has `CreateSkillResponse`, fetching one has `GetSkillResponse`, and so on. Removing the header leaves a set of four types. Code that names the beta types should move to `Skill`, `SkillVersion`, `DeletedSkill` and `DeletedSkillVersion`.